A support team lead fields messages from customers asking for a copy of their data. She sits in while the company's lawyer sets up a new assistant, and she asks why it needs to know where user records are stored and who answers these messages.

The assistant is the privacy-legal plugin from Anthropic's claude-for-legal repository, and these messages are data subject access requests (DSARs). Part 3 of the plugin's cold-start interview asks about DSAR volume ("one a month or a hundred?"), who handles them (the user, or a support team with a runbook), and which systems a DSAR touches.

The answers feed the `/dsar-response` skill in specific ways. The systems list drives the locate step, in which the user's data is found. The handler determines who gets the runbook, which here would be her team. The SLA, the agreed response time, drives deadline calculations.